Jonas pinned the TypeScript Agent SDK at v0.3.290 and imports it from `@anthropic-ai/claude-agent-sdk/core`, the entry point for applications that bundle the SDK with their own dependencies. `query()` imports fine, but when he adds `getSessionInfo()` for a new dashboard, the export isn't there.

The `/core` entry itself needs v0.3.282 or later, and some of its exports need newer releases than that. The alpha `prewarm()` function is available from `/core` in Agent SDK v0.3.314 or later. The `getSessionInfo()` function needs v0.3.326 or later. The alpha functions for session forks, Remote Control and usage stats need v0.3.354 or later.

Jonas's version is below all three thresholds. Raising the pin to v0.3.326 lets this import work:

```typescript
import { getSessionInfo } from "@anthropic-ai/claude-agent-sdk/core";
```

If he later wants the alpha usage stats functions on the same dashboard, he will need v0.3.354 or newer.